A code-review tool calls Claude through two Amazon Bedrock endpoints, `bedrock-runtime` and `bedrock-mantle`. To offer eligible business customers reviews with no stored requests, its developer ran one command and assumed the whole account was done.

That covers only one endpoint. For zero data retention (ZDR), the retention mode is set to `none`, which blocks any model that would store requests or responses, and each endpoint holds its own setting. The command he ran handles `bedrock-runtime`:

```bash
aws bedrock put-account-data-retention --mode none --region us-east-1
```

For `bedrock-mantle`, he separately sends the request under "Set account-wide data retention in a specific Region" in AWS's data retention guide, with the mode `none`. Both changes belong only in accounts that have ZDR, in each AWS region in use, and not where the account or project serves Claude Fable, which `none` can block.